**Async tool calls don't gate the calls that follow**

An async tool call on the Claude Messages API, answered right away with `status: "running"`, leaves Claude free to call other tools. Those can include a deploy, refund or payment tool whose approval or check hasn't passed yet. The application's own code is the main safeguard here: it enforces the approval or check when the risky call arrives. Claude's reading of a tool result shouldn't be what holds the step back.